**Q: How do I kill a `/loop` in Claude Code where Claude picks its own wait times?**

That is a self-paced loop, the kind you get when you omit the interval, and the keyboard stops it. While the loop is waiting for its next iteration, press `Esc` on an empty prompt. Pressing `Ctrl+C` while Claude is idle also works, with one exception: `Ctrl+C` doesn't stop the loop in a background session that you've attached to, so use `Esc` there. Once the loop is stopped, Claude Code shows a `Pending wakeup cancelled` notice. These keys apply to self-paced loops only. A fixed-interval loop such as `/loop 5m` ignores them and has to be cancelled by asking Claude.